For the ECS service to pick up a new Claude Code Agent image, a new deployment is forced:

```bash
aws ecs update-service --cluster <EcsClusterName> --service <EcsServiceName> --force-new-deployment
```

Before that, the image must reach ECR. It is built at the project root with `docker build -t claude-code-agent:latest .` and tagged with the `EcrRepositoryUri` output, held in `ECR_URI`. Docker logs in through `aws ecr get-login-password --region us-east-1 | docker login --username AWS --password-stdin $ECR_URI`, and `docker push $ECR_URI:latest` uploads it. These post-deployment steps come after setting the API key in the infrastructure README of the archived repository anthropics/riv2025-long-horizon-coding-agent-demo.